**Q: Egress policy is enabled in our MCP tunnel Helm chart, and a new server gives `upstream connection failed`. Our existing servers share the release's namespace and work fine. Can I list only the new one?**

Not if the list is empty today. With the egress policy on in a Claude Enterprise MCP tunnel install, a server that produces `upstream connection failed` or `DNS lookup failed` needs an entry in the top-level value `networkPolicy.egress.mcpServers`.

An empty list leaves a default rule in place that allows all pods in the release's namespace. The first entry ends that rule, so add your other servers in the same edit, then apply the change. For a research preview tunnel, this applies from release 3.0.0.